**When a stored Plugin version is not yet usable in claude.ai**

A Plugin version can be stored by the Claude API while claude.ai cannot use it yet. The API reports that state with HTTP status 503. Because the version was in fact stored, the error says what was kept: the strings `plugin_id` and `plugin_version_id` appear in a `RegistrationPendingErrorDetails` object. The code for this condition in the organization Plugins resource is:

```
error_code: "registration_pending"
```